The Meeting SDK triage intake in the Zoom plugin for Claude is a checklist with six steps. The first establishes which SDK and which platform are involved. The second, for the web, separates Client View from Component View. The third asks whether the user is joining or starting a meeting, and in which role. The fourth collects the exact inputs, the fifth assigns the problem to a symptom bucket, and the sixth gathers a minimal reproduction together with logs.